**Why events go missing in a Zoom Contact Center integration**

If expected events do not arrive in a Zoom Contact Center integration, the listener is the place to look. Either it was registered too late, or it was detached unexpectedly. Both explanations are the ones offered for this symptom by the decision tree in the Contact Center Web 5-Minute Preflight Runbook, a pre-debugging checklist that ships with the partner-built Zoom plugin for Claude in Anthropic's knowledge-work-plugins repository on GitHub.